Tomás, a QA engineer, is testing a chat app's text box by having Claude drive the interface through computer use. He notices that an image comes back after every single step and wonders whether those images are only a convenience for him.

They are there for Claude. In computer use, each time Claude performs an action such as typing text or clicking a button, it immediately receives a screenshot so it can understand what happened. This feedback is essential, not a nice-to-have. In one example, Claude uses the computer tool to type "Did you read @", and the returned screenshot shows "Did you re" in the page's text box. The image is how Claude learns what the page actually holds after its action. Tomás should treat the screenshot after each action as a required part of the loop.